The Bash tool's shell in Claude Code was changed in version 2.1.314, dated October 30, 2026, in how it handles `which`. It began clearing any inherited `which` alias or function, and it stopped passing exported `which` and `unsetenv` functions to commands. As a result, `which` referred to the system command or to the zsh builtin.